The Funnel plugin for Claude, a cross-channel marketing analytics integration, lists three forecasting tools in the Claude marketplace on claude.com:

- `measurement_get_forecast_model_accuracy`
- `measurement_list_forecast_channels`
- `measurement_run_forecast_what_if`

Every one of them has the word forecast in its name and begins with `measurement_`, a prefix shared by 13 of the plugin's 24 tools.